**Side by side: a plain upload and an expiring upload (Claude Files API, Go)**

Both listings store a file with the Claude Files API through the Claude API Go SDK (1.65.0 or later, no beta header). They differ in one field of `anthropic.FileUploadParams`.

Listing A sets no expiry:

```go
f, _ := os.Open("./upload_me.txt")
defer f.Close()

meta, err := client.Files.Upload(ctx, anthropic.FileUploadParams{
    File: anthropic.File(f, "upload_me.txt", "text/plain"),
})
```

Listing B gives the file a lifetime, where `report` is the opened `report.pdf`:

```go
temporary, err := client.Files.Upload(ctx, anthropic.FileUploadParams{
    File:             anthropic.File(report, "report.pdf", "application/pdf"),
    ExpiresInSeconds: anthropic.Int(86400),
})
```

What stays the same: in each case `File` is an `io.Reader`, and `anthropic.File()` labels the bytes with a filename and a content type for the multipart upload. Each call also returns an `ID`, the `file_id` by which later message requests name the file.

What differs:

| | Listing A | Listing B |
|---|---|---|
| Content type | `"text/plain"` | `"application/pdf"` |
| `ExpiresInSeconds` | omitted | `anthropic.Int(86400)` |
| `ExpiresAt` in the metadata | the zero `time.Time` | the expiry time, 86,400 seconds after upload |

The zero `time.Time` in Listing A is Go's empty time value. Here it means that the file has no expiry, and code should not read it as a date in the past.

Listing B's number has limits. `ExpiresInSeconds` must be a whole number of seconds from 3,600 (1 hour) to 7,776,000 (90 days), and the count begins at the upload. The value is fixed once the file is uploaded. An expiry is also no guarantee of deletion, so Listing B should not be treated as a way to ensure that the PDF's contents are removed.